An IT administrator at an architecture firm, Grace, keeps a two-step checklist for ending test logins: clear the saved credentials in the testing tool, then cancel the same access separately at the identity provider. She wonders whether the second step is still needed.

Clearing OAuth state in the MCP Inspector web client or TUI also revokes the grant at the authorization server, following RFC 7009. The grant is the access approved during sign-in. Revocation accompanies the clear unless the server's **Revoke tokens on clear** setting is off.

One further limit applies. A grant is revoked only where the endpoint can be shown to belong to the issuer that minted it. A token bound to a different issuer is cleared without revocation and reported as such, so Grace should read that report before dropping her manual step.